A café owner reads her weekly growth page, likes it, and then worries that she has just agreed to let an assistant answer five reviews under her name. She also sees a list of regulars who have stopped coming.

Neither item moves without her. The marketing-monday skill in Anthropic's Small Business plugin tells Claude that nothing posts publicly until the owner has read it, one review at a time. The rule comes along intact when the `review-reputation` skill is chained into the brief, because a merged brief does not become blanket approval to reply on the owner's behalf. For the lapsed regulars, the skill does not start win-back drafts inside the brief. If that quiet-customer list is worth working, Claude points her to `/reactivate` instead.